**Link profile** and **Skip for now** are the two choices on the **Link your partner profile** card, which Anthropic's Verification Portal presents after an end customer logs in from an enrollment link. The first accepts the link, and the second continues to the portal with nothing linked. The portal shows the name of your Anthropic organization and the user profile's ID, and the card names your platform, that ID, the customer's organization and when the invitation expires.